Prompt caching in the Claude API includes thinking blocks when Claude is working through a tool loop. A thinking block holds Claude's reasoning, and a tool result is the output that the application returns after Claude calls a tool. Thinking blocks are cached together with the tool results that follow them. In a weather lookup, the `thinking` block that precedes the `tool_use` call is cached with the `tool_result` that comes after it.